Tomás maintains a small open-source library and uses Claude Code for his git work. He wants his commits and pull requests to carry no attribution at all, and he'd like a single switch for it. His settings file, however, is shared with contributors, some of whom run older releases of the CLI.

Claude Code 2.1.281 added that switch to `settings.json`:

```json
{
  "attribution": false
}
```

It hides all commit and PR attribution. The shared file is where Tomás needs care. Older CLI versions skip a settings file that holds `"attribution": false`, so a contributor on an earlier release would have that file skipped. In files shared across versions, the object form of `attribution` should stay. Tomás keeps the object form in the shared file and uses `false` only in a file that older versions don't read.